**Could someone show me a complete curl command, headers included, for listing memories on the Claude API? I've never called it before.**

Set `MEMORY_STORE_ID` to your memory store's ID (it has the form `memstore_...`) and `ANTHROPIC_API_KEY` to your API key, then run this request against the beta List Memories endpoint:

```bash
curl https://api.anthropic.com/v1/memory_stores/$MEMORY_STORE_ID/memories \
    -H 'anthropic-version: 2026-10-21' \
    -H 'anthropic-beta: agent-memory-2026-07-22' \
    -H "Authorization: Bearer $ANTHROPIC_API_KEY"
```

The command sends three headers: `anthropic-version` with `2026-10-21`, `anthropic-beta` with `agent-memory-2026-07-22`, and `Authorization` with your key as a bearer token. Since it has no query parameters, the defaults apply. You get the first page for the whole store, with up to 20 items and `content` set to `null` on each memory.